**I'm about to write to a prospect whose company visited our site, and I want the message to feel personal. What help does the Leadfeeder plugin offer?**

That job belongs to `outreach-companion`, the Outreach Companion skill in the Leadfeeder plugin for Claude. It is meant for the moment when you want to prepare a personalised message. You name either a contact or a company, and the skill pulls the visit context and recent signals for that contact or company. What it returns is a set of structured talking points for your outreach. You don't have to invoke it by name: ask Claude for a draft of personalised outreach and Claude picks the right skill.